Claude API prompt caching bills three operations as multiples of a model's base input price. A 5-minute cache write, which stores content that stays valid for 5 minutes, costs 1.25x. A 1-hour cache write, valid for 1 hour, costs 2x. A cache read (hit), which retrieves stored content, costs between 0.025x and 0.1x depending on the model, and its duration is the same as that of the preceding write. On Claude Opus 5.5, whose base input price is $4 per million tokens, the two writes cost $5 and $8 per million tokens.